Each night a Ruby job at a property-management company first asks Claude to sort the day's maintenance requests, then drafts replies to tenants. The developer pasted her monitoring setup between those two steps, and she wants the sorting call recorded as well.

With OpenTelemetry tracing in the Anthropic Ruby SDK, order matters. The tracer provider, the OpenTelemetry object that spans (timed records of operations) are created through, must be registered before the first call that should be traced. She moves the `OpenTelemetry::SDK.configure` block to the start of the job, ahead of the sorting call. A plain client with no extra options can be created after it. This version prints each span to the console:

```ruby
require "anthropic"
require "opentelemetry/sdk"

OpenTelemetry::SDK.configure do |config|
  config.add_span_processor(
    OpenTelemetry::SDK::Trace::Export::SimpleSpanProcessor.new(
      OpenTelemetry::SDK::Trace::Export::ConsoleSpanExporter.new
    )
  )
end

client = Anthropic::Client.new
```